Hannah, a technical writer on Windows, wants a Claude Desktop **Code** tab session to work in an isolated copy of her docs project. She chooses to run it in its own worktree, Desktop's way of isolating a session, and sees "Git is required."

Sessions with their own worktree depend on Git. Hannah installs Git for Windows from git-scm.com/downloads/win and tries again. On other systems, the download is Git from git-scm.com/downloads.

Her deskmate sees the same prompt without using worktrees at all, and his case is different. On Windows, Claude Desktop versions before 1.49585.0 asked for Git before starting any local session. For him the answer is to update the app.